**Q: How do we verify that we have the unified HIPAA configuration and not the older local-mode one? Our Owner couldn't find anything that says so.**

Have an Owner go to **Organization settings > Data and privacy** (claude.ai/admin-settings/data-privacy-controls) and look for a row named **Unified HIPAA configuration** with a check mark. That row confirms the unified configuration, which is an organization setting on Claude Enterprise plans.

A missing row doesn't settle the question, because an organization can have the unified configuration even when the row doesn't show. Ask your Anthropic account team, or contact Anthropic Support at support.claude.com if you don't have an account team. The **HIPAA configured** label in Claude Desktop can't answer it either, since it looks the same under the earlier configuration for Claude Code (local mode) and Cowork (local mode).